Elena maintains her own `docs` server and revises its instruction packs several times a day. Each edit brings the Claude Code approval prompt back, because her earlier approval covered only the previous version. She wrote the server herself and wants to stop clicking through.

An `allow` permission rule approves all versions of a server's MCP skills, meaning skills delivered by an MCP (Model Context Protocol) server. The rule is:

```text
Skill(mcp__docs__*)
```

It must go in user settings or managed settings, and it requires Claude Code v2.1.331 or later. How the server was added decides whether it takes effect. It works for servers added at user or local scope and for managed servers. It does not work for connectors, `.mcp.json` servers, or plugin servers. Since skills can direct Claude to run code, Elena uses it only for a server she trusts.